A response file answers a Safety Case in Enterprise Frontier Safeguards (beta) from the bucket that holds your Safety Cases. Its path depends on the storage provider. On Amazon S3, write it to:

```
review-responses/<case_id>.json
```

In a Google Cloud Storage bucket set up with the Terraform file from the Claude Console, write it to:

```
<organization ID>/review-responses/<case_id>.json
```

Check the file against the rules for a valid file, since Anthropic counts only a valid one as a response.